Dispatchers at a courier firm expected delivery stops to pop onto their map one at a time. Instead, the route sometimes lands in a few big chunks, or in one piece when the call finishes. The developer rechecks the setup: streaming is enabled, and the `plan_route` tool has `eager_input_streaming` set to `true`.

The explanation is that `plan_route` is a strict tool. Fine-grained tool streaming on the Claude API normally delivers input piece by piece as Claude writes it, but strict tools are an exception. Even with the field on, a strict tool's input can arrive in larger parts or all at once at the end of the call.

The call's block can also stay open with its input cut short. The map code should cope with any chunk size, and the app should run the tool only when the stop reason is `tool_use`.